A sales vice president skims bid recommendations between meetings. One of them says to bid and then adds that it had no actual-cost comparable and no quote history. He asks the estimator why the caveats are there when the answer is yes anyway.

They come from the `customer-inquiry-intake` skill in the Claude for Manufacturing plugin, which reads a customer's request for quote and returns a provisional bid/no-bid recommendation. The skill has Claude name whatever it could not check, such as manufacturability when there is no capability profile, or actual cost when ERP closed-work-order cost is unavailable.

Its reason is that a recommendation that does not name what it could not check reads exactly like one that checked everything. The plugin's shared file `absent-is-not-zero.md` exists to prevent that failure. Without the caveats, the vice president could not tell a partial check from a full one.